An existing Anthropic commitment, if an organization has one, can be applied to buying a work management platform through the Claude Marketplace. Buyers there will find a "Request to buy" option and an invitation to contact the team about the right path for their organization. The product offered on those terms is Asana, listed as an agentic work management platform powered by Claude.